# Reading `paused_reason` on a scheduled deployment

`paused_reason` tells you why a scheduled deployment stopped firing. A scheduled deployment is the Claude Managed Agents feature (beta) that starts agent sessions on a cron schedule, and every trigger attempt is logged as a deployment run.

**Someone paused it.** After the Python SDK call `client.beta.deployments.pause(deployment.id)`, the field holds `{"type": "manual"}`. Scheduled triggers are suppressed from then on, while sessions started by earlier runs keep working.

**The platform paused it.** When a trigger meets a session-creation error that cannot be recovered from, it records a failed run and pauses the deployment. An archived environment, an archived vault, and an archived subagent that the agent references (`agent_archived_error`) all have this effect. The value at `paused_reason.error.type` mirrors `error.type` on the failed run, so the cause is visible on the deployment itself.

One value needs interpretation. `unknown_error` is what the next scheduled trigger records when the deployment's agent version, its advisor, or an agent it lists uses a retired model. Claude Platform on AWS behaves differently: a retired model causes no pause, and each trigger records `session_creation_rejected_error` until the agent is updated and the deployment is moved to the agent's latest version.

**Clearing the field.** `client.beta.deployments.unpause(deployment.id)` clears `paused_reason`. The schedule picks up at its next occurrence, and triggers missed during the pause are not backfilled.

There is no need to poll for these changes. Pausing, unpausing and archiving (`client.beta.deployments.archive(deployment.id)`) each emit a webhook event, listed under Deployment events among the supported event types.